"Manage all projects" is a Claude Security setting for an organization. It decides whether members who have "Triage all projects" may also manage every project in their workspace, including archived projects and projects not shared with them, and change the owner of any project. When the setting changes, the Compliance API (`GET /v1/compliance/activities`) lists an update of type `claude_security_manage_all_projects_enabled` in a `ClaudeOrganizationSettingsUpdated` activity, with optional, nullable boolean values.